A lawyer at a small cosmetics brand spots lookalike packaging every few weeks and usually writes a polite note before doing anything firmer. Setting up the ip-legal plugin from the anthropics/claude-for-legal repository, she needs a way to tell it that.

Part 4 of the cold-start interview, "Enforcement posture" (2-3 minutes), asks where her practice lands on an apparent infringement, such as a knockoff mark, a copied image or a product that looks too close. It offers three postures. Aggressive means sending cease-and-desist letters early and being willing to file. Measured means starting with a soft letter or outreach and escalating only if ignored or if commercial impact is real. Conservative means asserting only when filing is probable and the business has signed off on the fight. Her habit of opening with a polite note matches Measured.